**Dropping the pre-flight arithmetic for long generations**

Getting as much output as will fit might seem to require measuring the prompt and subtracting it from the context window. On the Claude Messages API that calculation is unnecessary. The application sends its request and inspects how the response ended. When generation stopped because no room remained beside the input, Claude has delivered the most tokens that this input allowed, and the reply counts as truncated. The `stop_reason` value that marks this outcome is `model_context_window_exceeded`.